"It's configured, so why does nothing happen when I type it?" Hana, a freelance developer who switches between her own Zoom login and a client's, has set up a typed command for a chatbot. She tries it in Team Chat and her webhook, the endpoint that should receive the event, stays quiet.

One pitfall listed in the team-chat skill of the partner-built Zoom plugin, in Anthropic's knowledge-work-plugins GitHub repository, is worth checking in her case. Zoom Team Chat slash commands for the Chatbot API are account-scoped, meaning a command is tied to a particular Zoom account. The skill's warning reads: "Commands are account-scoped; make sure you're testing in the right account."

Before she digs into her handler code, Hana should confirm which account she is signed into in Team Chat and that it is the right one for the command. Then she can run the command again from there.